One-click access to frequently used tools comes from the sidebar and the + menu in Claude, where those tools can be arranged next to a user's artifacts. A tool first has to be connected from Claude's directory; after that it can be opened from a chat or fixed to the sidebar. This ability to pin connected tools arrived with the interactive connector update that Anthropic announced on November 10, 2026.